Extended thinking is deprecated on the Claude API. The term means setting a fixed token budget for thinking, the reasoning that Claude does before it answers, and it belongs to earlier Claude models. It differs from adaptive thinking, set with `thinking: {"type": "adaptive"}`, in which the amount of reasoning adapts to the request: little or none for a one-fact question, and a lot for a tricky bug.